**Q: Nobody here has ever touched the publishing policy for Claude plugins. I assume that means members can't publish anything yet?**

That assumption is wrong: when no one has picked a **Publishing** value, your plan's default is in effect, and the default isn't **Off** on either plan. On Team it's **Open**, so members can publish plugins and skills to the organization without review (where your organization scans what members publish, a plugin goes live after the security scan passes). On Enterprise it's **Requires review**, which holds each request until a reviewer approves it, though some Enterprise organizations default to **Open** instead. To pick a value deliberately, go to **Policy** in **Organization settings** and set **Publishing**.